Tomás builds internal tooling, and his company wants the agents inside incident.io to know its in-house procedures and reach its own systems. He is unsure how that knowledge gets in, and one connection a colleague started is not working.

What he is dealing with are incident.io extensions. The listing for the incident.io plugin in the Claude marketplace describes two kinds: plugins of skills, and connectors, which can be MCP servers or HTTP APIs. Together they give incident.io's agents an organisation's own knowledge and tools. The plugin's extensions skill handles three tasks around them: setting them up, explaining them and troubleshooting them. Each matches something Tomás needs. He can ask Claude to explain how extensions work, to help set one up for the company's procedures, and to troubleshoot his colleague's broken connector.